**Quick one: what's the order of stages for managing an Agent Skill in an enterprise, start to finish?**

There are six:

1. **Plan:** pick the workflows that are candidates for Skills.
2. **Create and review:** author the Skill, then require a security review and an evaluation suite.
3. **Test:** evaluate it alone and alongside existing Skills.
4. **Deploy:** upload through the Skills API and record it in your internal registry.
5. **Monitor:** track usage, collect user feedback, and rerun evaluations periodically.
6. **Iterate or deprecate:** update the Skill when workflows change or scores decline, and deprecate it when evaluations consistently fail or the workflow is retired.

Review and testing both come before deployment, and two of the six stages take place after the Skill is live.